The optional `errors` field on a hillclimb/v2 `Variant`, one version compared in an eval report, counts failed attempts from `errors.jsonl` plus rows marked `status:truncated`. It holds a total, counts per error class and a truncated count. The renderer presents them as a "WARNING N not scored" badge and never includes them in the means.

```ts
errors?: { total: number, by_class: { [cls]: number }, truncated: number }
```